**Q: I've got a custom Claude Code subagent that chews through huge log files. Can I get just that one to compact sooner?**

Yes, on Claude Code v2.1.296 or later. Add the `autoCompactWindow` field to that subagent's frontmatter, the YAML block in its definition file, and give it a token count of `100000` or more. This example sets a 200,000-token window for a log-reading subagent:

```yaml
---
name: log-reader
description: Reads long log files and reports the errors it finds
autoCompactWindow: 200000
---
```

Write the number as a plain integer such as `200000`. The purpose of the field is to make that one subagent compact earlier than it otherwise would, so pick a value below the auto-compact window it would normally inherit.